Evaluating an individual's performance and making employment decisions are two uses that Anthropic rules out for one Claude Enterprise reporting feature. The uses it names instead, in an article dated October 28, 2026, are helping admins understand how Claude is being adopted and informing investment planning. This guidance applies to smart reports, which surface what a team gets done with Claude and what the work costs.